**The "Claude on Google Cloud" course in Claude Academy**

Claude Academy teaches the use of Claude through Vertex AI, a Google Cloud service, in a course titled "Claude on Google Cloud". The lessons are grouped into eight topic modules, which appear in this order:

1. Accessing Claude with the API
2. Prompt evaluation
3. Prompt engineering techniques
4. Tool use with Claude
5. Retrieval Augmented Generation
6. Features of Claude
7. Model Context Protocol
8. Agents and workflows

A Final assessment follows the eighth module.

The opening module, "Accessing Claude with the API", holds the lesson that deals with the Google Cloud side by name: "Vertex AI Setup". It comes second, after "Accessing the API" and before "Making a request". The module then continues with "Multi-turn conversations", "System prompts", "Temperature", "Response streaming", "Controlling model output" and "Structured data", which brings it to nine lessons in all.

Assessment follows the same outline as the teaching. Every one of the eight topic modules closes with its own quiz, so the first module ends with "Quiz on accessing Claude with the API" and the last with "Quiz on agents and workflows". The Final assessment adds one more, the "Final assessment quiz", for a total of 9 quizzes. After that last quiz, the course outline lists a completion badge.